**This is my first time writing up a security finding, and it's for the Claude for Financial Advisors plugin. What am I actually supposed to put in the report? I don't have a patch, if that matters.**

Lacking a patch is fine. Anthropic's security policy for the anthropics/claude-for-financial-advisors repository lists four things for a vulnerability report: a description of the issue, the steps to reproduce it, its potential impact, and a suggested fix. The last item is conditional, requested only "if you have one." In your case, explain what the problem is, lay out how someone can make it happen again, and say what harm it could cause. Then submit it through the HackerOne submission form, since Anthropic's security program is managed on HackerOne.